An older attestation with no visible comment on the Security posture page in claude.ai may still have one stored, if it was made before data-handling settings stopped the organization from saving comments. Someone who clears that record of a security control deletes the unseen answer with it, and someone who attests again can delete it when the save is not refused. If the answer might be needed, the first step is to contact the Anthropic account team about this hidden comment.